**Dismissing Claude's review less often**

If your team keeps seeing **Claude's approval still stands; dismiss it** on the **Claude Approvals** check, and keeps removing Claude's review by hand, GitHub can take over much of that work. The trade-off is that most pushes will clear earlier approvals from all reviewers, who may then need to approve a second time. To accept that trade, ask a repository admin to enable **Dismiss stale pull request approvals when new commits are pushed**.